Consistent, professional styling for presentation slide decks is the stated purpose of one skill in the GitHub repository anthropics/skills. It delivers that styling through themes, each pairing complementary fonts for headers and body text with a cohesive palette given in hex codes, and each carrying a distinct visual identity meant for different contexts and audiences. Anthropic publishes this skill for Claude under the name theme-factory.